**The Admin API's boundary in project tag setup**

The Claude Admin API, whose project tag endpoints are in beta, has no way to create a tag key or a project. Several other tag settings also belong to an organization owner working at https://claude.ai/admin-settings/tags:

- archiving or restoring a tag key
- archiving or restoring a value on a key's list
- switching a key between **Predefined values only** and **Any value**
- allowing a key on chats and sessions, or requiring it on new ones